**Code execution and MCP connectors in a Claude batch: yes or no?**

Yes to both. Tool use works in the Message Batches API, Claude's interface for processing many Messages requests asynchronously, and that covers all the server tools: web search, web fetch, code execution, MCP connectors, advisor and tool search.

The exception is async tools, which aren't available in batch requests. Two things trigger a validation error for that reason: including the `wait_20261101` tool, and setting a `status` field on a `tool_result` block. Remove both from a request before adding it to a batch.